**Sandboxed code and Inference hooks: a blind spot?**

*I've built security gateways before, and nested execution is usually where visibility ends. If Claude writes code in the code execution tool and that code calls tools, I assume my server never hears about it.*

That assumption is wrong for Inference hooks (Claude Enterprise only). Tool calls made by code running in the code execution tool are sent to your AI security server, the HTTPS service that returns allow or deny verdicts, in separate tool call frames before those calls run.

Coverage has a different gap, though. Some tool calls might be left out of tool call frames, and a response containing only such calls generates no tool call frame at all. The absence of a frame therefore doesn't prove that Claude called no tools.